`ant apply` (`ant` CLI 1.30.0 or later) reads YAML, JSON, or Markdown for any Claude API resource except a skill. In Markdown, the frontmatter is the request body and the prose fills the kind's text field:

- Agent: `system`
- Environment: `description`
- Memory store: `description`
- Deployment: the first message

A vault has no text field, so its Markdown file cannot have prose.